**I thought rewriting a tool's arguments only worked if the hook also approved the call. Can I rewrite without approving?**

You can. In a Claude Agent SDK `PreToolUse` hook, the callback that runs before a tool call, `updatedInput` carries the modified arguments, and it doesn't require `"allow"`. What happens next depends on `permissionDecision`:

- `'allow'` auto-approves the rewritten operation.
- `'ask'` shows the modified input to the user.
- Omitting the field still applies the modified input, which then flows through the normal permission evaluation.

This Python return value puts a rewritten path, your `new_path`, in front of the user:

```python
return {
    "hookSpecificOutput": {
        "hookEventName": input_data["hook_event_name"],
        "permissionDecision": "ask",
        "updatedInput": {**input_data["tool_input"], "file_path": new_path},
    }
}
```